**Four request habits from Claude Opus 4.5 and Claude Opus 4.1 that Claude Opus 5.6 rejects**

Messages API code written for Claude Opus 4.5 or Claude Opus 4.1 often shapes output through request settings. Several of those settings fail once the model is `claude-opus-5-6`.

The first habit is tuning the sampling parameters: `temperature`, `top_p` and `top_k`. Any of them can produce a 400 error on Claude Opus 5.6, and setting one to its default value is no protection. The fields have to be absent, and the prompt takes over the job of guiding behavior. Code coming from Claude Opus 4.6 faces the same change.

The second is prefill, the technique of ending the request with a partly written assistant turn for the model to continue. Claude Opus 5.6 answers such a request with a 400 error. Structured outputs, which hold a JSON response to a schema, or instructions in the system prompt replace it.

The third is putting `output_format` in the request body. That structured outputs parameter is deprecated, and the API returns a 400 error for it unless the `structured-outputs-2025-11-13` beta header accompanies the request. Its value belongs in the newer field:

| SDK | Field |
|---|---|
| Ruby | `output_config.format_` |
| Java, PHP | `outputConfig.format` |
| C#, Go | `OutputConfig.Format` |
| Others, and the raw request body | `output_config.format` |

The fourth is specific to the Python SDK, v1.0 and later: handing `output_format` a schema dictionary makes the SDK itself raise a `TypeError`. One form survives untouched. A Pydantic model passed as `output_format` to `parse()` or `stream()` works with no edit and no beta header, since the SDK transmits it as `output_config`.